**Q: How can I tell whether old tool results really got trimmed while I'm running the Claude Cookbook memory and context management notebook? I'd like to see some numbers.**

A: The trimming you describe is context editing, the feature that automatically manages Claude's context, for example by clearing old tool results when the context grows large (`clear_tool_uses_20250919`). To make it visible, the Python notebook includes a helper named `print_context_management_info()` in `demo_helpers.py`.

It displays context clearing statistics, including the tokens saved and the tool uses cleared. Those figures help you see when context editing triggers during a session. Import it from the notebook's helper module:

```python
from memory_demo.demo_helpers import print_context_management_info
```